**Where do I put a dollar cap on a whole team in Claude Enterprise?**

Go to Organization settings > Usage > By group/tier. For each group you can enter a specific dollar amount or choose "Unlimited." This group spend limit is a per-user monthly figure that every member of the group inherits, so you don't have to set it person by person. An individual limit set on a member always overrides the group's limit, whether it is higher or lower, and an org-wide limit remains the hard ceiling. If a member has no individual limit and none of their groups has one, their spend isn't capped.